**We run a Claude apps gateway. Do I write the egress allowlist for Claude Desktop on 3P as `allowedEgressHosts`, like in the security profile examples?**

On a Claude apps gateway, use the key's earlier name, `coworkEgressAllowedHosts`. The same applies when you configure Claude Desktop on third-party (3P) versions before 19.28495.0. In those two cases, the key that the Restricted and Locked down profiles list as `allowedEgressHosts` goes into your configuration as `coworkEgressAllowedHosts`. For example, the Restricted profile's value `["*.example.corp"]` or the Locked down profile's empty list `[]` is written under that earlier name. With no Claude apps gateway and Claude Desktop 19.28495.0 or later, `allowedEgressHosts` is the name to write.